**Prefilled responses and migration**

Prefilled responses steer Claude by having the application write text into the last assistant turn of a Claude API request. That technique stops being supported at Claude 4.6 models and Claude Mythos Preview. Any application built around it has to adopt a different way of steering the reply when it migrates to those models or later ones. The restriction concerns the last assistant turn of the conversation, so that is the part of the request-building code to review.